# Anatomy of a raw HTTP call to Claude on Amazon Bedrock

A request to Claude on Amazon Bedrock's `bedrock-runtime` endpoint divides its information among three places: the URL, the authentication options and the JSON body. A cURL command makes each part visible.

```bash
eval "$(aws configure export-credentials --format env)"

curl https://bedrock-runtime.us-west-2.amazonaws.com/model/global.anthropic.claude-opus-5-6/invoke \
  --aws-sigv4 "aws:amz:us-west-2:bedrock" \
  -u "$AWS_ACCESS_KEY_ID:$AWS_SECRET_ACCESS_KEY" \
  -H "x-amz-security-token: $AWS_SESSION_TOKEN" \
  -H "content-type: application/json" \
  -d '{
    "anthropic_version": "bedrock-2023-05-31",
    "max_tokens": 1024,
    "messages": [{"role": "user", "content": "Hello, world"}]
  }'
```

**The URL names the model.** Between `/model/` and `/invoke` sits the inference profile ID, which is a routing prefix plus the base model ID. Here `global.anthropic.claude-opus-5-6` selects Claude Opus 5.6.

**The options authenticate.** The `eval` line sets environment variables from your AWS CLI configuration. cURL then signs the request: `--aws-sigv4` takes the string `aws:amz:us-west-2:bedrock`, `-u` takes the access key ID and secret access key joined by a colon, and the session token travels in the `x-amz-security-token` header. When the model ID contains a colon, use cURL 8.9.0 or later, which signs such a path correctly.

**The body carries the conversation.** It has three fields in this example: `anthropic_version` with the value `bedrock-2023-05-31`, `max_tokens`, and `messages`. The `content-type: application/json` header declares its format.

One condition lies outside the request itself. Claude Opus 5.6 is a Covered Model, a group of models that require 30-day data retention unless you qualify for zero data retention. You must meet that requirement before calling the model, however well formed the command is.